**Rollout checklist for Access Transparency, in time order**

Use this list when an eligible organization prepares to receive Access Transparency events, the Compliance API Activity Feed records that show when Anthropic personnel viewed covered Claude API content.

**Before enrollment**

1. Contact your Anthropic account representative. That is the route both for requesting the feature and for learning whether it is already enabled.
2. Start saving the `id` field from every Messages API response. Store it with your own metadata, such as the application, the end user, or the conversation.

**At enrollment**

3. Write down the date. Human access to content written to the Claude API on or after that date is covered. You might also receive events about earlier content, but the feature is not guaranteed to be retroactive. Coverage can begin up to 2 hours after enablement.
4. Set SIEM alerts and scheduled exports to look back 2 business days. An event reaches the feed within that period after the access, so a rule that assumes immediate arrival can miss it.

**When an `anthropic_access` event arrives**

5. Read `resource_details.id`. It holds a message ID in the `msg_...` form, the same value that the Messages API returned for the request:

```json
"resource_details": { "type": "message", "id": "msg_0ExampleExampleExample" }
```

6. Join that value against the IDs saved in step 2 to find exactly which request was viewed.

**On an ongoing basis**

7. To confirm that the record is unaltered, verify your organization's transparency log (beta). It is an append-only, signed record of Access Transparency events, and you check its inclusion and consistency proofs on your own infrastructure. It contains each event recorded after the log was created.